To see a project tag key's values from a shell, an eligible Claude Enterprise organization sends a request to `api.anthropic.com` with the key's ID in the path and three headers: the API version, the required project tags beta header, and a bearer credential.

```bash
curl https://api.anthropic.com/v1/organizations/apps/project_tag_keys/$PROJECT_TAG_KEY_ID/values \
    -H 'anthropic-version: 2026-10-21' \
    -H 'anthropic-beta: ce-project-tags-2026-10-09' \
    -H "Authorization: Bearer $ANTHROPIC_API_KEY"
```

The credential must be an organization-level Admin API key scoped `read:project_tags`. This command calls List Project Tag Values, a beta endpoint of the Claude Admin API.